**Sessions that outlive their machine-creation setting in Claude Desktop**

An administrator who withdraws a machine-creation command might expect Claude Desktop to stop reaching the machines it produced, but existing sessions keep the path open. Cleanup falls to individual users, who each archive the sessions they have on those machines. This holds in both cases that alter the setting: deleting the `sshHostCommands` entry outright, and giving it a different `id`, such as changing `"id": "devbox"` to another value.